**Q: So I asked for live text on my Claude Managed Agents stream and got no error at all, but the messages still arrive in one lump at the end. What am I missing?**

A stream that connects but only ever delivers buffered events had its `event_deltas` parameter stripped rather than rejected. That is the signature of a beta header that doesn't carry the feature, and it explains why you saw no error.

Buffered events are the complete records, such as `agent.message`. Deltas are the `event_delta` previews that arrive while the model generates. The Python call that requests them looks like this:

```python
client.beta.sessions.events.stream(
    session.id,
    event_deltas=["agent.message"],
    betas=["managed-agents-2026-04-01"],
)
```

One late-looking message is a different matter: a connection opened after a model request started receives no deltas for that in-flight request. Never seeing any deltas points to the header.